Closing a sale on Instagram while the creator is offline takes several steps: qualifying leads against real products and pricing, reviving quiet conversations, booking Google Calendar meetings, sending lead data to a CRM (customer relationship management system) and processing payment. One product described in an Anthropic case study does all of these, answering comments and direct messages in the creator's documented voice and reading forwarded content, videos, images, voice messages and text. It is ChatPlace's second product, called AI Agent.